**Timeline: Claude Code from 2.1.322 to 2.1.323**

These two consecutive releases of Claude Code, Anthropic's agentic coding tool, differ greatly in size. The first has a single changelog entry, and the second has a long list, of which a few entries appear here.

**Version 2.1.322**

- Fast mode arrived on Vertex in three regions: global, us and eu. If Vertex refuses fast mode, Claude Code falls back to standard speed.

**Version 2.1.323**

- *Retry ceiling.* The maximum of the environment variable `CLAUDE_CODE_OVERLOADED_RETRY_MAX_DELAY_MS` rose to 300000. It had been 64000.
- *Usage limits in workflows.* A workflow running in the desktop app's Code tab began to pause when it reaches a usage limit and to continue once that limit resets.
- *Prompts in workflows.* A prompt that an app marks as not typed stopped reaching a workflow's agents as the user's request.
- *Running commands in VS Code.* The extension started showing the live output of a running Bash or PowerShell command in the chat, placed under the command's card.
- *Folder trust in VS Code.* The extension added a Claude Code trust prompt that appears before the first session in a folder the user hasn't trusted. When the user declines, the folder's settings and MCP servers are left unused.

The scope varies by entry. The fast mode addition is specific to Vertex, the usage-limit pause is specific to the Code tab of the desktop app, and the last two entries belong to the VS Code extension.